If an application depends on compaction on demand or sends its requests through batch processing, it can't leave tool calls running there while Claude continues. An application that uses the MCP connector, server tools, server-side fallback, programmatic tool calling or the `thread` field is in a different position: the combination has limits but isn't ruled out. The capability in question, on the Claude Messages API with Claude Opus 4.8 or a newer model, is async tools, built from running results (`status: "running"`), late results and the `wait` tool.